Enterprise Frontier Safeguards (EFS) is reached through a different door on each platform. For this Zero Data Retention beta, Claude Platform customers use the Programs page in the Claude Console, Amazon Bedrock customers get access through AWS, and customers of Claude Models on Google Cloud (Google managed) go through their Anthropic account team. Offering EFS to your own customers has its own starting point, apart from getting EFS for your organization's use.